**Am I right that the Poptin plugin for Claude has a skill for checking how my popups and emails are doing?**

You are. The skill is `analyze-poptin-performance`, one of four in the "Email Marketing & Pop Ups - Poptin" plugin on the Claude marketplace. It reviews the performance of both Poptin popups and Poptin email campaigns. It has two further jobs: it inspects saved segments, meaning audience groups already stored in Poptin, and it lists contact-property definitions. All of this is done using the connected Poptin account. Creating or updating segments and contact properties is described under a different skill in the plugin, `manage-poptin-audiences`.